Finding the `supported` flag for web search, summarize-style compaction or a context-management entry means looking one level inside `capabilities` in the Claude API's beta Get a Model response (`GET /v1/models/{model_id}`). In the example response, `web_search` and `code_execution` are found under `capabilities.server_tools`. The `summarize` entry belongs to `capabilities.compaction`. Three more entries, `compact_20260112`, `clear_tool_uses_20250919` and `clear_thinking_20251015`, are grouped under `capabilities.context_management`.